A dental-supplies distributor, whose Claude organization has HIPAA readiness enabled, is building a session browser with a filter by product. Staff use several Claude products on their computers, but only two of the filter options ever show results.

This matches the coverage of the Claude Compliance API. In organizations with HIPAA readiness enabled, local sessions (sessions on users' machines) from products other than Cowork and Claude Code are not included. The filter for local sessions should offer those two products and explain that the others are outside the API's coverage.

Two more limits shape what the browser shows. Local session transcripts are retained for 30 days in organizations with HIPAA readiness enabled, so older ones appear only if the tool exported them in time. Local sessions for which zero data retention is in effect are also left out.